For the toughest coding or agentic jobs that run for a long time, a team may wonder whether Claude Fable 5.2 would do better above its default `high` effort on the Claude API. The condition for moving up is a measured improvement on that team's workload. Anthropic's internal coding evaluations showed only a small rise in scores at the next level, paired with much heavier token use. That next level is `xhigh`.